# Design note: two kinds of data behind one switch

In a Claude Desktop third-party (Desktop 3P) deployment, the **Report desktop usage to this organization** switch in the Enterprise Admin Console governs two kinds of data. They come from different programs on different schedules.

**Usage reports from Claude Desktop**

The app sends counts every few minutes during use and when it quits. Anthropic stores them for the organization, tied to the user's Claude account. Each report is limited to a session count (one per conversation in the Claude or Code tab), token counts per conversation and model (input, output, cache read, cache write), an estimated cost, the tab, the model identifier, and the date and time. It adds a random identifier for the conversation and another for the app installation, the latter shared with crash reports and product analytics. Environment values complete it: app version, operating system type and version, processor architecture and a fixed product label, for example `1.49585.0`, `darwin`, `24.6.0`, `arm64`, `claude-desktop`.

**Settings download records from Claude Code**

Claude Code running outside Claude Desktop, in a terminal, an IDE or a script, fetches the organization's settings at sign-in, at every start, and hourly while a session stays open. With the switch on, Anthropic records these downloads for members whom the organization allows to sign in from Claude Code. A record consists of the member's Claude account ID, the organization's ID and inference provider, the time, the Claude Code version, and fixed labels such as product name and plan type. It is kept for 365 days.

**The contrast**

A usage report measures activity and carries a random installation identifier. A download record notes that settings were fetched and doesn't identify the computer.